With several hundred search matches on screen, the developer of a beekeeping-supply shop's advice bot is tempted to run one big find-and-replace. The bot calls Claude through the `anthropic` Python SDK and is moving from 0.x to 1.x.

The upgrade calls for sorting every match before any edit, because the same string can mean different things. There are four classes:

- **SDK call site:** code that calls the Anthropic SDK. Edit it.
- **Unrelated use of the same name:** a hive `temperature` reading, `urllib.parse`, or an `httpx` call to a shipping service. Leave it.
- **Test:** edit it, and keep the test meaningful.
- **Docs, README snippet or notebook inside the scope:** edit it.

The developer labels each line of the hit list with one class, works through the edits, and runs the same searches again at the end as verification.